# Webhooks in Claude Managed Agents

A session in Claude Managed Agents is a long-running interaction with an agent. Most of the real-time exchange travels over the session's SSE event stream. Webhooks serve a second purpose: they tell an application that a major state change has happened, so the application does not have to poll for it.

Webhooks are a beta feature, under the beta header `managed-agents-2026-04-01`, on the Claude API and on Claude Platform on AWS. They are not eligible for ZDR, with one exception for self-hosted Managed Agents under Legacy ZDR. Sessions are stateful resources, and a transcript persists until you delete it.

## What a delivery contains

An event holds a `type` and an `id`. The object itself is not included, so the receiver retrieves it with a `GET` call. Two benefits follow: a retried delivery cannot hand over stale data, and every delivery stays small.

Deletion events break the fetch pattern. After `session.deleted`, `vault.deleted`, `vault_credential.deleted`, `agent.deleted`, `deployment.deleted` or `environment.deleted`, nothing remains to retrieve, and the event is the final word on that resource.

## The four session status events

| Event | Meaning |
| --- | --- |
| `session.status_run_started` | The session moved to `running`. It fires on every such transition, not only the first. |
| `session.status_idled` | The agent needs input, such as a tool permission approval or a new user message. |
| `session.status_rescheduled` | A transient error occurred, and the session is retrying on its own. |
| `session.status_terminated` | The session ended through an unrecoverable error or because it was archived. |

Because `session.status_terminated` has two possible causes, receiving it does not by itself prove that something failed.